**Project memory in Claude Cowork**

Project memory is what Claude learns from the conversations held inside a Claude Cowork project, a workspace tied to one stream of work. It builds up over time as the user works, and the user doesn't write it. Every conversation adds to what Claude knows about that work, so the next task in the project opens with things like the client's situation, last week's decisions and the items still open already in hand.